Tenants report leaks and broken heaters through an apartment maintenance chatbot built on Claude Fable 5.2. After the system prompt was edited mid-conversation, one thread hit a 400 error. The developer's patch asks the Claude API once to discard the bad reasoning, then marks the thread "repaired" in the database. The tenant's next message fails again.

The patch used `prefix_mismatch_behavior: "drop_block"`, a beta setting under `thinking.block_binding` that requires the `thinking-binding-controls-2026-08-01` header. It acts only on the request that carries it. The thread's thinking blocks fail the prefix check because `system` differs from what preceded them when Claude produced them, and they stay invalid on every later request that sends them while the edit is in place.

The flag should therefore mean "send `"drop_block"` on each later request in this thread." Dropped blocks aren't billed, but dropping them can cost more.